Before drafting a standup update from Slack activity, Claude needs to know who the current user is: the user ID goes into the message search filter `from:<@USER_ID>`, and the display name goes into the heading of the update. The `standup` command of the partner-built Slack plugin in anthropics/knowledge-work-plugins covers this in step 1, where Claude is told to fetch the current user's profile by omitting `user_id` from a call to `slack_read_user_profile`.